**Claude Opus 5 as a migration test bed**

Claude Opus 5 accepts either form of computer use, Claude's desktop control tool: the computer toolset (`computer_toolset_20260801`) and the earlier `computer_20251124` tool, one form per request. That makes it the model for testing the request and agent-loop changes needed before moving to Claude Opus 5.5, which on the Claude API and Google Cloud accepts only the toolset and returns a 400 for `computer_20251124`.